**Can Claude's orchestration mode example express a plan like "repeat this check per module, branch on failures, then merge the findings" in one Workflow call?**

Not as an executable plan. The example's Workflow tool, which launches parallel subagents, accepts only a flat list of subtask strings. The Python harness runs those subtasks, runs a verification wave over the results, and returns both.

A harness built for real workloads typically adds sandboxed orchestration scripts for this. The model writes a short orchestration program containing branching, loops and reduce steps (steps that combine many results), and the harness executes that program inside an isolated interpreter. In your case, the per-module repetition becomes a loop, the failure handling becomes a branch, and the merge becomes a reduce step.